**Why a configured advisor isn't attached to requests**

Two conditions keep Claude Code from sending a configured advisor, the second model meant to give Claude guidance, along with the main model's requests. One is rank: the advisor is lower than the main model, as with Opus 4.8 advising Sonnet 5.5, and a notification and the output of `/advisor` report it. The other is recognition: either model is one that Claude Code doesn't know. Both come from the check that Claude Code runs before each request is sent, and the API repeats it afterward. This two-stage check is the pairing validation of the deprecated advisor tool.